**claude.ai/code only shows a GitHub login button. Do I have to connect GitHub?**

*I wanted to check on Claude Code from my phone, but I'm not keen on linking my GitHub account. Am I stuck?*

It depends on where you want the work to run. To work in a GitHub repository in a cloud session, you need a GitHub connection: either connect your GitHub account, or, if you use the GitHub CLI, run `/web-setup` from the Claude Code CLI in your terminal.

If you'd prefer to skip GitHub entirely, use Remote Control. It lets Claude Code run on your own machine while you monitor it from a browser or phone, which covers what you're after.